Tomás wants to see which model each teammate leans on, but that column in his export is empty on every line. He is calling the legacy Claude Enterprise report `GET /v1/organizations/analytics/user_usage_report` (API key scope `read:analytics`) without asking for a breakdown. The fields `model`, `context_window` (`0-200k` or `200k-1M`), `inference_geo` (`global` or `us`) and `speed` (`fast` or `standard`) stay null unless that dimension is in `group_by[]`.

```bash
curl -G https://api.anthropic.com/v1/organizations/analytics/user_usage_report \
    -H "Authorization: Bearer $ANTHROPIC_API_KEY" \
    -d 'starting_at=2026-09-01T00:00:00Z' \
    -d 'group_by[]=model'
```

Some nulls remain after grouping. `model` can be null for usage not attributed to a specific model, such as code execution or some flat fees. `context_window` can be null where no pricing tier applies, such as code execution. `inference_geo` can be null where the region is unset, which are the rows that `inference_geos[]=not_available` matches. New integrations should use `GET /v1/organizations/analytics/usage`.